`.addTool(...)` attaches one `BetaRunnableTool` to a request for the beta tool runner in the Claude API's Java SDK, so two tools take two calls. The method is on `MessageCreateParams.builder()` from `com.anthropic.models.beta.messages`, next to the model, token limit and user message. `BetaRunnableTool` and `BetaToolRunner` are imported from `com.anthropic.helpers`. In the code below, `getWeather` and `calculateSum` are runnable tools built earlier.

```java
AnthropicClient client = AnthropicOkHttpClient.fromEnv();

BetaToolRunner runner = client.beta()
    .messages()
    .toolRunner(MessageCreateParams.builder()
        .model(Model.CLAUDE_OPUS_5_6)
        .maxTokens(1024)
        .addUserMessage("What's the weather like in Paris? Also, what's 15 + 27?")
        .addTool(getWeather)
        .addTool(calculateSum)
        .build());
```